Access logs at a ski-resort booking company show objects being written and deleted under a folder called `verify/`. The company holds its own bucket for a Claude Platform trip-planning assistant and asks the vendor's developer what is behind the activity.

That prefix belongs to the verify role in the Enterprise Frontier Safeguards (EFS) Terraform setup file for Amazon S3, the role used by "Test setup" and later checks. Under `verify/*` and `safeguards-data/verify/*` it can put, get, delete and hard-delete probe objects (`s3:DeleteObjectVersion`) and list their versions. It also reads the bucket's configuration.

For encryption, the role may call `kms:GenerateDataKey` and `kms:Decrypt` on the bucket's key, but only through S3:

```hcl
Condition = { StringEquals = { "kms:ViaService" = local.s3_via_service } }
```

The published copy lets the developer show this policy for review; the customer runs only the **Connect storage** dialog box's file.